`allowed_domains` restricts Claude's web fetch tool to the listed domains, while `blocked_domains` names domains that it never fetches from. A single tool definition cannot combine the two.

```json
{"type": "web_fetch_20250910", "name": "web_fetch", "allowed_domains": ["example.com", "docs.example.com"]}
```

This example is a Messages API tool definition. On Claude Managed Agents, the domain fields are set on the `web_fetch` entry of the agent toolset, and that entry accepts `max_content_tokens` too.